An IT lead at a regional insurance broker has two questions on the same afternoon. For a brand-new project, he can't tell which part of Zoom to build on. For an app already under way, his developer is stuck on credentials, tokens and permissions.

The Zoom plugin for Claude, in anthropics/knowledge-work-plugins, sorts both through its entry skill, `start`, whose routing table matches what a user wants to the skill that handles it. Choosing the right Zoom surface for a new project goes to `plan-zoom-product`. Setting up OAuth, tokens, scopes or app credentials goes to `setup-zoom-oauth`, a workflow for choosing the auth model, scopes and redirect flow for a Zoom app. He can bring either question to `/start`: the new project leads to `plan-zoom-product`, and the developer's credentials problem leads to `setup-zoom-oauth`.